# Where PreSkillShellCommand sits in Claude Code's handling of injected commands

A skill in Claude Code can contain injected commands: shell commands that run while the skill, or a command such as `/security-review`, loads. In a skill's file they appear as `` !`<command>` `` or in a ` ```! ` block. `PreToolUse` hooks don't fire for them, so Claude Code v2.1.332 and later provides a dedicated hook event, `PreSkillShellCommand`.

The order of checks determines what the hook sees. Claude Code performs its permission check on injected commands first and calls the hook afterward, so only commands that passed the check arrive. The hook is still called in `bypassPermissions` mode.

Auto mode adds a second path. An injected command that would otherwise need approval is not run during loading. Claude may run it later as an ordinary tool call, and that call triggers `PreToolUse` rather than `PreSkillShellCommand`. A script meant to log or block shell commands therefore belongs on both events.

Each call delivers the common input fields, `permission_mode` among them, plus six more: `tool_name` (`Bash` or `PowerShell`), `tool_input.command` (the command as it would run), `tool_use_id`, `command_name`, `command_source`, and `invoked_by`. The `tool_use_id` identifies this command but matches no tool call in the transcript.

The hook holds a veto and nothing more. It can stop a command, but it can't approve or rewrite one. Exiting 0 with no decision, or answering `permissionDecision: "allow"`, lets the command proceed only if no other hook blocks it. Answering `"ask"` or `"defer"`, or supplying any `updatedInput`, is treated like `"deny"`, and the command is blocked.